# How to ask for a portfolio save in `/pre-meeting`

These steps describe how the `/pre-meeting` skill of Anthropic's Claude for Financial Advisors plugin has Claude request permission before saving a portfolio to an analytics platform such as BlackRock Advisor Center.

1. **Check that a save is coming.** No question is asked when nothing will be written: when Claude analyses a portfolio already saved, the platform isn't connected, there are no holdings to build from, or the security search (which resolves each position on the platform) failed.
2. **Check for earlier agreement.** The request is made once per conversation. After the advisor agrees, further saves in that conversation proceed unasked, and the closing chat message still names each of them.
3. **Wait until the last useful moment.** Ask after the listing of saved portfolios and the security search have both returned.
4. **Word it as a real question.** It covers what would be saved, where, under what name, why, that it stays, and both answers:

   *"Nothing is saved for [household] in your [platform] library, so to run its risk and stress-test analytics I need to save these holdings there as "[name]", and I can't delete it afterwards — OK to save it, or should I leave the analytics out?"*

   It should be short enough to answer with a word. Stating that a save is about to happen is not asking.
5. **Put it last.** Any other open question, such as a proxy or exclusion for an unresolved position, goes in the same message above it, so a bare "yes" clearly answers the save. If Claude is asking which saved portfolio to use, that question's new-save option replaces this sentence.
6. **End the turn.** The save, the analytics and the document follow the answer.

Agreement is required because the plugin has no tool for deleting a saved portfolio, so it remains in the advisor's library.